A science teacher has finished a practice session in a debate simulator that Claude built for her. Several of her answers on nuclear energy were marked weak, and she can see the verdict without understanding the cause.

She can continue the conversation with Claude and ask for a detailed review of each weak point. The request covers four things: the reason it was weak, the faulty assumption behind it, how a skilled opponent would have used the gap, and a better answer. She writes:

"Review my responses from the practice session. From each weak point you identified, explain: (1) why it was weak, (2) what assumption I made that was flawed, (3) show how a skilled debater would have exploited that gap, and (4) a stronger version of what I could've said."